A sales-reporting assistant generates a summary file in one step, then runs a shell command to archive it and gets back a missing-file error. The developer gave Claude both a shell on the company's machine and Anthropic's tool for running code, and believed that they shared a disk.

They are two separate execution environments. The Claude bash tool is a client tool, so its commands run in the local bash session that the developer's application owns. The code execution tool runs in Anthropic's sandboxed container. No state passes between the two, which explains the symptom: the summary was written in the container, and the archive command looked for it locally.

When a request includes both tools, the prompt should help Claude tell the environments apart. For this assistant, creating the summary and running `tar -czf backup.tar.gz ./data` both through the bash tool keeps the files in one session.